**I expected each MCP group to write its own decision process and escalation rules into its charter. Why isn't that how it works?**

SEP-2149, the Final process proposal on MCP group governance created 2025-01-15, deliberately keeps two layers apart. Fixed governance rules cover what is consistent across all groups: decision-making, membership tiers and escalation. The per-group charter covers what each group defines for itself: its scope, leadership roster and deliverables.

The reason is to stop groups from accidentally diverging on process while preserving flexibility where it matters. In practice, the governance rules apply to every Working Group and Interest Group automatically, and a charter does not need to repeat them.